"Claude takes research to new places" is a post that Anthropic published on April 15, 2025 about the Claude apps. It announced two new capabilities. The first was Research, a mode in which Claude searches for information and returns an in-depth answer. The second was a Google Workspace integration, which connects a user's email, calendar and documents to Claude. Anthropic presented both as ways to make Claude a more informed and capable collaborator.